**Fixed pipelines versus an agent: two designs at Descript**

The video editing company Descript has used Claude in two architectures. The first was a set of structured workflows, where Claude was integrated in mid-2024. The second is Underlord, a fully agentic system.

| | Structured workflows | Underlord agent |
|---|---|---|
| Structure | Predetermined steps, with the LLM as an API call in a fixed pipeline | A generalized agent with broad context and low-level tools |
| Examples | "Edit for clarity," "Create clips" | Asking where in a script an infographic might help, then pushing back on the suggestions |
| Handling variation | Broke down at the edges | Supports collaborative back-and-forth |

According to Anthropic's case study, Claude excelled in the early workflows at understanding how content flows and at producing compelling clips from longer videos. The weakness lay in the hard-coded orchestration. "Edit for clarity" would chunk a script, send it to an LLM and batch-apply cuts, so a request to edit only a few paragraphs, or to put the edits in a new composition, could not be accommodated. Head of AI Engineering Rachel Bloch Mellon said that for such requests, even an open prompt box "just wasn't going to work."

Descript describes Underlord as a "co-editor to assist in creation, rather than a tool that can one-shot to a final result." Head of AI Product Aleks Mistratov said collaborative workflows "were impossible with one-shotting and workflows, and are far more possible now with the agent."

The general design was also a bet that the agent would improve as frontier models did. Descript's upgrade from Claude Opus 4.5 to Opus 4.6 lifted quality metrics across the board on offline evals with the agent harness untouched. Descript reported that 30%+ of projects used Underlord at some point, and that users who engaged with it converted from free to paid at a 46% higher rate than otherwise active free users who did not.